**Removing a test app's link while another app stays linked**

Say one customer is connected to both your test app and a second app, and only the test connection should end. In the Claude Console, open the test app's **Overview** tab, find the customer under **Linked customers**, and choose **Unlink** from the row menu. Avoid the **Unlink** on the User profiles page for this job, whether in a row menu or at the top right of a profile's page. That control ends the profile's connections to every app you have, test apps included. Both controls belong to Linked billing in the Claude Platform OAuth beta.